**I'm worried my bulk embedding job will die halfway when Voyage throttles me. How does the Claude Cookbook's Pinecone example cope with that?**

It waits and retries. To avoid a Voyage `RateLimitError`, the February 2024 Python notebook on retrieval-augmented generation with Pinecone wraps each batch's `vo.embed` call in a try/except loop. On failure it sleeps 5 seconds and tries the same batch again until the call succeeds.

```python
from time import sleep

done = False
while not done:
    try:
        res = vo.embed(descriptions_batch, model="voyage-2", input_type="document")
        done = True
    except Exception:
        sleep(5)
```

`vo` is the Voyage client and `descriptions_batch` is a slice of up to 100 product descriptions. The notebook noted that Voyage allowed 300 requests per minute at that time. The handler catches `Exception` in general and has no retry cap, so any error triggers the same wait and retry.